After a package upgrade, Tomasz's C# onboarding tool for a language school began failing at one call with a `NotSupportedException`. The tool uses `AnthropicAwsClient`, the AWS client in the Anthropic.Aws package of the Anthropic C# SDK, and the failing line makes a `UserProfiles.ActionUrls` request. His first idea was to wrap the call in a retry loop.

Retrying does not address the cause, because the exception is deliberate. Version 0.7.0 of Anthropic.Aws, released on 2026-10-20, made `AnthropicAwsClient` throw `NotSupportedException` for `UserProfiles.ActionUrls` requests. The reason given was that the AWS gateway doesn't support those requests. Going back to an older package version would not add that support to the gateway either. Tomasz removes the `UserProfiles.ActionUrls` request from the code path that runs on `AnthropicAwsClient`.